**A reviewer's checklist for Task 1 of Anthropic's initiating-coverage skill**

The initiating-coverage skill, in the equity-research plugin of Anthropic's financial-services repository, sets quality standards for the company research document that Claude writes in Task 1 (Company Research). A person checking a draft against those standards can ask the following questions.

*Content depth.* Does each section reach its minimum word count? Is the analysis substantive rather than just descriptive? Does it use specific examples and quantitative data, cite sources throughout, and stay objective and balanced?

*Management bios.* Are there bios of 300-400 words for 3-4 key executives? Does every bio include the current role, prior experience, key accomplishments and education, with enough detail to assess track record and capabilities? Does the Management Team section also address board composition and governance, insider ownership and management's track record?

*Competitive analysis.* Are 5-10 specific competitors analyzed, with both direct and indirect ones among them? Is relative positioning assessed on key dimensions? Are the company's competitive advantages and its vulnerabilities identified with specific data and examples?

*Risk assessment.* Does the draft name 8-12 distinct risks, each described in 50-100 words? Are all four categories present? The skill's ranges by category are 4-6 company-specific risks, 3-4 industry/market risks, 2-3 financial risks and 2-3 macroeconomic risks.

*Writing quality.* Is the tone professional and analytical? Does the text lead with key insights and avoid generic statements?